An engineer at an online tutoring startup is unsure how a question router tells "put a Zoom meeting in my page" apart from "build my own video experience". The example router for the `zoom-general` skill, part of the partner-built Zoom plugin in Anthropic's knowledge-work-plugins repository, separates these intents with three keyword flags, called signals, matched against the lowercased query.

`meetingEmbed` fires on "meeting sdk", "embed meeting", "join meeting ui", "client view" or "component view". `meetingCustomUi` fires on phrases such as "custom meeting ui", "zoommtgembedded", "zoomapproot" or "component view". `customVideo` has its own list:

```ts
customVideo: hasAny(q, ['video sdk', 'custom video', 'attachvideo', 'peer-video-state-change']),
```

Here `q` is the lowercased query and `hasAny` returns true if `q` contains any listed word. Because "component view" appears in two lists, a tutor-app prompt containing it sets both `meetingEmbed` and `meetingCustomUi`.